**Our analysts supervise a Claude Fable 5.1 agent and often come back after lunch to read only its last message. Can I prompt it so that works?**

A brief system prompt addition handles this for human-in-the-loop work such as supervised tasks or pair programming. State when Claude Fable 5.1 should write text for the user and what each update should hold. This wording asks for an opening line, short updates along the way, and a self-contained recap:

```text
Before you start, say in a line what you're about to do; brief updates while you work help the user follow along. Close with a short recap that stands on its own — what you found, what you did, and what's next — so a reader who only sees the last message has the full picture.
```

Add it after removing any instructions that suppress narration.